**Our pipeline keeps event times as epoch values rather than text. What are the exact rendering rules for getting back to what the Access Transparency log hashed?**

You have to reproduce the text the Activity Feed served, because leaves in Anthropic's transparency log (beta) take timestamps byte for byte. Both fields are RFC 3339 in UTC with a `Z` suffix, but their fractions follow separate rules.

`created_at` has no fractional digits when its microseconds are zero and exactly six otherwise. `accessed_at` has zero, three, six, or nine digits, whichever is shortest while preserving its nanoseconds exactly. Half a second past 18:40:00 would therefore render as `2025-07-08T18:40:00.500000Z` in `created_at` and as `2025-07-08T18:40:00.500Z` in `accessed_at`. On a whole second, neither field has a fraction.